**We serve Claude through Amazon Bedrock in one product and Google-managed Claude Models on Google Cloud in another. Is Enterprise Frontier Safeguards setup the same on both?**

It differs, and each has its own route. Offering Enterprise Frontier Safeguards (EFS) to customers, with their safety data in a bucket you or they hold, is in beta on both platforms.

For Amazon Bedrock (bedrock-runtime), use the process called "Offer Enterprise Frontier Safeguards on Amazon Bedrock", which covers both applying and setting up. For Claude Models on Google Cloud (Google managed), use the Google Cloud setup steps for platforms in place of the standard setup steps. Note the "Google managed" label, since Claude Models on Google Cloud (Anthropic managed) is a separately listed platform.